A compliance gap can leave the open-gaps report while still being kept in the tracker, and that is what happens when its status becomes risk-accepted. In Anthropic's regulatory-legal plugin, the user triggers this with `/regulatory-legal:gaps --accept` and a gap ID such as `GAP-002`. Two more fields go with it: a `Rationale` and an `Accepted by` line naming a person with authority. The gap-surfacer skill in the claude-for-legal GitHub repository calls this Mode 4, "Risk-accept a gap."